**Q: I'm new to Anthropic's defending-code-reference-harness repo. My understanding is that the patch skill works from the triaged findings and has a second agent check its work. Did I get that right?**

Yes, on both counts. As described in Anthropic's guide "Using LLMs to secure source code" (May 27, 2026), the patch skill consumes the triage output. Triage is the earlier step that deduplicates findings, assigns severity and prioritizes what needs fixing. From that output, the patch skill generates a candidate diff for each finding, and an independent reviewer agent checks each one. The diffs are candidates: the guide holds that a human still needs to own each patch.